**Q: I assumed fast mode always needs the `fast-mode-2026-02-01` beta. On Claude Models on Google Cloud (Google managed), my standard-speed retry after a refusal returns 400. Related?**

Yes, if the retry carries that beta. On Claude Models on Google Cloud (Google managed), a standard-speed request that includes `fast-mode-2026-02-01` returns a 400 error. Fast mode doesn't need the beta on that platform, so leave it off.

Remove it from the original request too, not only from the retry. With client-side fallback, the SDK middleware that resends a refused request would send the beta again on its retry, and a standard-speed retry would then fail. The same advice covers a retry that you write yourself: don't send `fast-mode-2026-02-01` on this platform.